A bucket that's refused for Transcripts and Safety Cases needn't block the rest of your Enterprise Frontier Safeguards (beta) setup on Claude Platform. You can save the workspace with just **Sealed Safety Data storage** pointing at your Amazon S3 bucket, provided the page presents the right option; without it, your Anthropic account team is the one to ask. Look under **Safety Case and Transcript storage** in the Claude Console for the choice named **Not copied to your storage**.